**I've just installed Anthropic's Small Business plugin and haven't picked any special report format. What will I actually see when plan-payroll finishes?**

You get the default, a visual artifact: an HTML page in the plugin's house style. The plan-payroll skill has Claude lead with the cash verdict (covered, tight, or short) as the first stat tile. The page also shows the overdue-invoice reminders that were sent with their projected collections, set in tabular-nums, and the totals of the staged payroll run, with a pill marking any flag left open. Cash that is only projected carries that label. An owner whose preference is "best for skill" gets the same page, because the output is one screen that answers "can I make payroll".